Four kinds of research material can be reached from Anthropic's `litigation-legal` plugin (claude-for-legal repository), each by its own connector. For U.S. court opinions, PACER dockets and citation verification, the connector is CourtListener. State trial court dockets, rulings, verdicts, and analytics on judges and opposing counsel come from Trellis. A user's own eDiscovery projects are accessed with Everlaw. Read-only Consilio ediscovery, in which every record is cited to source, is provided by Aurora.